**Add organization** is an expandable section of the Organizations page in Claude for Government, used by tenant administrators to create a new organization (a workspace with its own users, seats, spend caps and settings). It has three fields: **Name**, **Primary Owner email (optional)** and **Billing account**, the last being where the organization's credits and seats come from. Once added, the organization shows up in the list immediately, and the administrator can click through to its organization admin view.